An open-source volunteer is reviewing a pull request to the Anthropic SDK for Ruby that adds a feature users can switch on. While reading the diff she notices two things. The change adds an option that the PR description never mentions, and one code path now behaves differently even when the feature is left off.

`REVIEW.md` in anthropics/anthropic-sdk-ruby treats both as findings to report as Important, alongside functional bugs. The first item covers a new public name, parameter or option that the PR description does not list. The second covers "a behavior change that still applies with the PR's feature switched off". She writes two comments: one names the unlisted option, and the other points to the code path whose new behavior runs regardless of the switch.